Contentful MCP is a Claude marketplace plugin whose tool list includes tools for Contentful content types. Two are named for whole content types: `create_content_type` and `delete_content_type`. Two more are named for a field of a content type: `delete_content_type_field` and `disable_content_type_field`. Through the Contentful Remote MCP App, individual tools can be toggled on or off for AI clients.